Thinking is listed for all Claude models on each platform that supports it, from the Claude API to Amazon Bedrock, Claude Platform on AWS, Claude Models on Google Cloud and Microsoft Foundry. The feature lets Claude reason through a problem before answering. Availability is uniform, but configuration is not. Each model has its own default setting and its own set of accepted values for the Messages API `thinking` field. For instance, `thinking: {"type": "disabled"}` works only on models that accept that value.